# Code review: a Windows configuration for the MCP Filesystem Server

A teammate drafted this `claude_desktop_config.json`, the file that tells Claude Desktop which local Model Context Protocol (MCP) servers to start:

```json
{
  "mcpServers": {
    "filesystem": {
      "command": "npx",
      "args": [
        "-y",
        "@modelcontextprotocol/server-filesystem",
        "C:\Users\username"
      ]
    }
  }
}
```

**What can stay.** The key `"filesystem"` is a friendly name, and it is what Claude Desktop shows for this server. `"command": "npx"` runs the server with the npx tool from Node.js, and `"-y"` confirms installation of the server package automatically.

**No version on the package.** The Filesystem Server should always be pinned to an exact version. Look up the current one on the package's npm page, and update the pin when a security fix is released. Keep in mind that pinning the package leaves its dependencies uncovered.

**Path format.** On Windows, directory paths in this file are written with doubled backslashes, as in `"C:\\Users\\username\\Desktop"`. The placeholder `username` also has to become the real computer username.

**Scope.** Every argument after the package name is a directory the server may access, and the draft hands over the whole user folder. The server runs with the user account's permissions, so whatever file operation the user can do manually, it can do too. Narrow the list to folders you are comfortable with Claude reading and modifying. More can be added later.

The revised file:

```json
{
  "mcpServers": {
    "filesystem": {
      "command": "npx",
      "args": [
        "-y",
        "@modelcontextprotocol/server-filesystem@2.4.1",
        "C:\\Users\\username\\Desktop",
        "C:\\Users\\username\\Downloads"
      ]
    }
  }
}
```